`client.with_middleware(timing_middleware)` adds a timing step on top of the middleware that an Anthropic Python SDK client was created with. Middleware is a function that runs around each request the SDK sends. Below, the one request runs both `logging_middleware` and `timing_middleware`, while any other request made on `client` runs `logging_middleware` alone. The returned copy shares the client's HTTP client and should not be closed.

```python
import time
from typing import Any

from anthropic import Anthropic, APIRequest, APIResponse, CallNext


def logging_middleware(request: APIRequest, call_next: CallNext) -> APIResponse[Any]:
    print(f"-> {request.method} {request.url}")
    response = call_next(request)
    print(f"<- {response.status_code}")
    return response


def timing_middleware(request: APIRequest, call_next: CallNext) -> APIResponse[Any]:
    start = time.perf_counter()
    response = call_next(request)
    print(time.perf_counter() - start)
    return response


client = Anthropic(middleware=[logging_middleware])

message = client.with_middleware(timing_middleware).messages.create(
    model="claude-opus-5-6",
    max_tokens=1024,
    messages=[{"role": "user", "content": "Hello, Claude"}],
)
```